**Q: I'm following the "Claude with Amazon Bedrock" course and want the computer use demo running locally. What do I need first, and does it have to be one particular Docker product?**

Any Docker runtime will do, and orbstack.dev is one option. As taught in that Claude Academy course, setting up Anthropic's computer use reference implementation has three prerequisites:

1. A Docker runtime installed on your system.
2. An AWS profile configured locally. It is usually "default", and you can find its name in the AWS credentials file.
3. The reference implementation from the Anthropic quickstarts repository.

With those in place, the container starts with a single `docker run` command. The full setup guide is in the quickstarts repository on GitHub.